# Troubleshooting GitHub links for Claude Code on Team and Enterprise plans

These entries concern the Git providers page (claude.ai/admin-settings/source-control), which shows GitHub organizations linked through the Claude GitHub App.

**An organization I unlinked is linked again.** **Unlink from this workspace**, in the organization's row menu, ends the link and leaves the app installed. By default, when a member signs in with GitHub, Claude can link accounts that the member owns where the app is already installed. To prevent a repeat, limit which accounts can be linked or uninstall the app from the organization on GitHub.

**I can't remove a member's personal account.** Member connections can link personal accounts too. Ask the account's owner to uninstall the app from it. If your organization limits which accounts can be linked, an Owner can instead see linked personal accounts on the page and unlink them directly.

**An allowed account shows Not linked.** Someone who owns the account on GitHub still has to link it. One route is an Owner connection: an Owner or Claude Ship admin clicks **Connect** or **Add organization** in the GitHub section, then installs the app on an organization that they own. The other is a member connection, which requires installing the app on the account first.

**Merges are blocked after unlinking.** Check whether the organization runs Claude Approvals on those repositories. Approvals should be turned off there before the unlink, because otherwise a required check can block merges.

**Code Review or a scheduled task stopped.** This follows from unlinking. Code Review and similar features stop on the account's repositories, and scheduled tasks run there by a Claude agent identity turn off. A member's own cloud scheduled tasks are left on.